A product designer's team brings extra people onto Zoom to-do items during a launch and drops them once it ships. An engineer building their internal dashboard needs calls to see who has been brought in, add more, and remove someone.

For this the Zoom Tasks API offers three Collaborator operations. The partner-built Zoom plugin in Anthropic's knowledge-work-plugins repository records them in its Tasks reference:

```
GET    /tasks/items/{taskId}/collaborators
POST   /tasks/items/{taskId}/collaborators
DELETE /tasks/items/{taskId}/collaborators/{userId}
```

Getting a task's collaborators has operation ID `Getcollaboratorsofatask`, with only the first letter capitalized. Adding collaborators is `addTasksCollaborators`. Removing a collaborator is `removeTaskCollaborator`, which names the person by `{userId}` in the path. Collaborators have their own tag and paths, separate from the assignee endpoints under `/tasks/items/{taskId}/assignees`.